The setting `git.max_push_bytes` (`CMA_GIT__MAX_PUSH_BYTES`) puts a ceiling on the number of bytes that one push can send on self-hosted Claude Managed Agents. It defaults to `2147483648`, which is 2 GiB, and can't go below `1048576`. A related setting, `git.max_concurrent_transfers` (`CMA_GIT__MAX_CONCURRENT_TRANSFERS`), counts requests instead of bytes: it is the most Git requests that one server carries at the same time. Its default is `32` and its minimum is `1`.